Access Transparency on Claude Platform on AWS is enabled workspace by workspace and keeps a record of Anthropic personnel access to the data it covers. A workspace gets it when you turn on Enterprise Frontier Safeguards (EFS, in beta) there, or when you attach a customer-managed key to it. You can't turn Access Transparency off afterward. If you offer EFS to your customers, different rules apply in the organization that carries their traffic.